claude.ai is the place to check a Slack channel before destroying its `anthropic_beta_claude_tag_slack_channel` Terraform resource. Removing a channel from Claude Tag also deletes configuration that Terraform doesn't show, and the channel's list of plugins is one example. Do the check before deleting the resource block and running the final `terraform apply`, since the removal can't be undone. The resource, from Anthropic's Terraform provider, calls the Claude Tag API, which is in beta and open to Claude Enterprise organizations only.